The in-house cost meter of a grant-writing assistant reads low. It adds up the top-level `usage` totals of each Claude API response, and it started undercounting once the team enabled compaction and the advisor tool.

The advisor tool is a beta feature that lets the executor model, which runs the main loop, consult a stronger advisor model on hard decisions. When either the advisor tool or compaction is enabled, some tokens are reported only in `usage.iterations` and are absent from the top-level totals.

The meter needs two changes. It should sum over `usage.iterations` instead of the top-level counts. It should also price `advisor_message` entries at the advisor model's rates, not the executor's. With Claude Sonnet 5.5 as executor and Claude Opus 5.5 as advisor, for example, the `advisor_message` entries are priced at Claude Opus 5.5's rates.